**Who runs a tool once it has been chosen?**

Choosing a tool and executing it are two different steps when an app like Claude for Desktop answers a question with help from an MCP (Model Context Protocol) server. Selection belongs to Claude, which reviews the available tools and settles on one or several. Execution belongs to the MCP client, which sends the call through the MCP server. So if a user asks about weather alerts in Texas and `get_alerts` runs, Claude picked that tool and the client executed it.